**A podcast tool chosen on reputation alone**

A solo developer making a show-notes generator for podcasters picked a Claude model because a friend praised it. Now she can't say whether it suits her product. Choosing a Claude model means weighing three criteria, and each one turns into a question she can answer about her own app:

- **Capabilities:** which features and capabilities does the application need? Hers must turn a transcript into a tidy outline.
- **Speed:** how quickly does the model need to respond? Her users upload an episode and return later, so a short wait is tolerable.
- **Cost:** what is the budget? This covers two things, development usage while she builds and production usage once podcasters sign up.

With the three answers written down, she has a basis for balancing capabilities, speed, and cost when she picks a starting model to test.